**Forum thread: "Does my C# request think if I never set `Thinking`?"**

**Question.** I maintain a .NET service on the Anthropic C# SDK. My `MessageCreateParams` sets only `Model`, `MaxTokens` and `Messages`. It was written for Claude Opus 4.8. We are trying Claude Opus 5 now and may go to Claude Opus 5.6 later. Will the model reason before answering, and can I prevent it?

**Accepted answer.** It depends on the model, because an unset `Thinking` property means different things.

On Claude Opus 4.8, and on Opus 4.7, your request got no thinking. On Claude Opus 5 the identical request runs adaptive thinking, the mode where Claude decides for itself when and how much to think. Writing out `ThinkingConfigAdaptive` would give you exactly the same result there.

You can turn thinking off on Claude Opus 5 with `ThinkingConfigDisabled`, subject to one condition on `OutputConfig.Effort`: the effort must be `high` or lower. Pair the disabled variant with `xhigh` or `max` and the API returns a 400. Since Claude Opus 5 defaults to `high` and you do not set effort, your request would meet the condition.

**Follow-up from the asker.** For Claude Opus 5.6, should I add `ThinkingConfigAdaptive` to be sure that it thinks?

**Reply.** There is no need. Thinking is always on for Claude Opus 5.6, Claude Sonnet 5.6 and Claude Opus 5.5, so leaving the property out is equivalent to sending the adaptive variant. If you add `ThinkingConfigDisabled` for Claude Opus 5, remove it before moving to any of those three models, which return a 400 for it at every effort.